**Q: Why does my `claude` terminal session say "Selected 12 lines from" a file I never mentioned? Can I stop that?**

That line appears because the Claude Code CLI is connected to VS Code through the Claude Code extension. While connected, the CLI sends your editor selection and the active file's path with each prompt. When a selection is included, the transcript shows `⧉ Selected N lines from <file>`, with the line count and file filled in.

To limit this for all files, turn off both the **Attach Selection** and **Attach Open File** settings of the extension. Search VS Code's settings for "Claude Code" to find the extension's settings. The all-files approach calls for switching off the two together.